`logLevel: "debug"` has the Anthropic TypeScript SDK record HTTP requests and responses, with headers and most bodies. Three kinds of body stay out: file uploads and downloads, streamed responses (apart from an event that the SDK can't parse), and error responses that the SDK retries. Some authentication-related headers, such as `authorization` and `x-api-key`, are redacted. Sensitive data in request and response bodies might remain visible.

```typescript
const client = new Anthropic({
  logLevel: "debug"
});
```